Closing every import host once the move to Claude Desktop on 3P (Claude Desktop on a third-party provider) is done can block things that are still needed. With MDM or a bootstrap server, features including auto-updates can use claude.ai and api.anthropic.com, so read the Telemetry and egress page first. In the other management setup, storage.googleapis.com is no longer required, but api.anthropic.com, claude.ai, hcaptcha.com, and *.hcaptcha.com must remain reachable, since they're required for the Enterprise Admin Console.